**Path in `allowed_domains` works for web search but not web fetch**

I put `example.com/blog` in `allowed_domains` on both tools in a Claude API request. Search results come from the blog as expected, but web fetch doesn't match any blog URL. Bug?

**Answer:** This is expected, because the two tools match entries differently. Web search supports subpaths and matches anything after the path, so `example.com/blog` matches `example.com/blog/post-1`. Web fetch compares the domain only, and an entry containing a path never matches a web fetch URL.

For web fetch, list the bare domain, which covers the whole site and not just the blog:

```json
{
  "type": "web_fetch_20250910",
  "name": "web_fetch",
  "allowed_domains": ["example.com"]
}
```